**`SDKRateLimitInfo` additions in the Claude Agent SDK for TypeScript**

`SDKRateLimitInfo` describes rate limits in the Claude Agent SDK for TypeScript. Version 0.3.181 gave it three fields for detecting credits-required rate limits: `errorCode`, `canUserPurchaseCredits` and `hasChargeableSavedPaymentMethod`. Version 0.3.191 added the value `seven_day_overage_included` to `SDKRateLimitInfo.rateLimitType` for per-model weekly usage limits. That release also added a `model_scoped` array to the usage response, listing per-model weekly limit windows with utilization and reset times.